`app/api/stream/[id]/route.ts` is the Deal Desk solution route that delivers Claude Managed Agents session events to the UI as server-sent events (SSE). It combines two calls, `sessions.events.list` and `events.stream`. Supporting it is `lib/sse.ts`, which holds the SSE encoder, the deduplication logic and the error-event bridge. Both files belong to Deal Desk, Anthropic's workshop sample in the anthropics/cwc-workshops repository.